Legal teams that want to plan, execute, review and complete complex legal work autonomously and end-to-end are the users of one company profiled by Anthropic on its Problem Solvers page. Anthropic calls the product an AI-native operating system for that work. It is Legora, and Max Junestrand leads the company as co-founder and CEO.